# Questions and answers about the `/ip-legal:portfolio` skill

The portfolio skill belongs to the ip-legal plugin in Anthropic's claude-for-legal GitHub repository. It tracks registrations, renewals, maintenance fees and use declarations in a register.

**How do changes to existing assets get into the register?**
They go through Mode 4, started with `/ip-legal:portfolio --update`. That mode divides into three sub-modes. A manual update records a filing that a user reports. A sync brings in the docket from a connected IP management system. A status change alters an asset's standing, for example by marking it abandoned.

**Will the skill tell me whether an asset should be renewed?**
No. It surfaces the deadline and the cost, and it leaves the choice to the business and the attorney. The skill regards renewal as a business call that turns on whether a mark is still in use, a patent is still valuable or a domain still matters.

**Can it take the place of an IP management system?**
For a multi-hundred-asset portfolio it does not. Systems such as Anaqua, CPA Global, Clarivate and Alt Legal provide direct registry feeds, deadline automation and annuity payment services.

**Who is it best suited for?**
The skill names two settings. The first is a smaller portfolio. The second is use alongside an IP management system, as a lightweight layer that surfaces what the system of record shows; the sync sub-mode of `--update` applies when such a system is connected.